Usage counting for risk detection in self-hosted Claude Managed Agents rests on the sessions that each check reviews. The first check takes in sessions from the last 28 days. Every daily check after it takes in sessions that are new or have changed since the previous check. Since each review is a call to Claude Haiku 5.5 that the server's inference provider bills, the set of reviewed sessions determines what a check uses.